**Why measurement continues past the switch**

Stopping a preserved-thinking audit at the request where the model changed leaves a gap. Imagine that request went to an older model that could not read the thinking blocks and also modified earlier content. Nothing about the modification is reported then. It shows up when Claude Fable 5.1 answers again, so all turns need to be scanned and measured. The Claude API returns a 400 at that point in `"error"` mode, and in `"drop_block"` mode it reports the prefix break as `prefix_binding_mismatch`.